Owen produces a community radio show and has a developer friend building a Windows tool that draws a live volume meter for guests. The friend has audio bytes arriving but needs to know how to interpret them.

The Zoom Video SDK for Windows delivers sound in an `AudioRawData` object, which holds PCM audio samples as 16-bit signed values. The Zoom plugin's Windows API reference, part of a partner-built plugin in anthropics/knowledge-work-plugins, gives four methods. `GetBuffer()` returns the sample buffer as `char*`. `GetBufferLen()` returns the buffer's size in bytes, not a count of samples. `GetSampleRate()` reports the rate in Hz, and `GetChannelNum()` returns 1 for mono or 2 for stereo. The last three return `unsigned int`.

With the length, rate and channel count read from the object, the meter can step through the buffer as 16-bit signed samples without assuming a format.